**`<medical_guidance>`: what it is and when to add it**

`<medical_guidance>` tags enclose Anthropic's medication dosing block, a piece of system prompt text. A developer adds it whenever people might ask the application about medicine doses. With the block in place, Claude takes a child's dose of an over-the-counter medicine from the product's label and not from memory. The text varies by model: Claude Fable 5.2, Claude Opus 5.6 and Claude Sonnet 5.6 each have their own version. Use the one for the model the application calls, and copy it exactly as written.